**Where is the error code when an EFS storage request is refused?**

*My Admin API call for our customer-owned S3 bucket got rejected and the Python SDK raised an error. Where should I look for the specific code? Is it different in the CLI?*

Look for `error.details.error_code` in the response body. When the API refuses a customer-owned storage request for Enterprise Frontier Safeguards (beta), the Python SDK call fails with an error whose text contains the entire body, so print that text and find the field there. The TypeScript and C# SDKs behave the same way. With the `ant` CLI, the whole response body is printed on a refusal, and the same `error.details.error_code` field is the one to read.